**Q: I heard you can tag Claude chats and Claude Code sessions with a cost code now. That's open to everyone who uses Claude, isn't it?**

No. When Anthropic announced tags on chats and sessions on December 11, 2026, it released the feature as a beta for eligible organizations on Claude Enterprise. Two conditions apply together: the organization must be on Claude Enterprise, and it must be eligible for the beta. For organizations that qualify, the beta covers tagging chats, Claude Code sessions, and Cowork tasks with a cost code. Even there, the feature stays off until an Owner turns it on in Organization settings.